**Pausing Claude in a Slack channel without losing its memory**

A team that wants a break from Claude Tag but expects to bring it back can keep the channel's memory and routines, which return when Claude is added to the channel again. Sessions may still expire in the meantime if the organization has set a retention period and they sit inactive beyond it. The options that erase nothing themselves are the three lightest ones: telling Claude to stay quiet, running `/remove @Claude`, and turning off the scope's switch.